**Q: I saw Zoho Projects in the Claude marketplace. What does that plugin actually do?**

The Zoho Projects plugin lets Claude control Zoho Projects data and task operations. Its listing in the Claude marketplace describes it as "Zoho Projects MCP for Task & Project Automation", and it works through MCP tools, which are named operations that Claude can call. The listing sums up its purpose this way: "Control Zoho Projects data and task operations through MCP tools." Among those tools are getAllProjects, createTask and updatePhase, so the operations include both retrieving records and creating or changing them. The listing has an "Add to Claude" button for adding the plugin.